Support engineers at a robotics vendor report that Claude's troubleshooting add-on still gives last month's calibration steps, although a developer uploaded new ones. The developer wants to know what is stored and what people actually get.

The Plugins API for Claude Enterprise organizations tracks these separately. Every upload creates a new, immutable version, whether it comes from the API, from claude.ai or from a Git synchronization. A plugin has two pointers: `latest_version_id` is the newest version, and `served_version_id` is the version that members are served.

`GET /v1/organizations/plugins/{plugin_id}` looks up the plugin. Fields like these show a newer version that is stored but not served, because the plugin is pinned to an earlier one:

```json
{
  "served_version_id": "pluginver_01Km7tL4pR9xF5sU2zV3jP6q",
  "served_version_pinned": true,
  "latest_version_id": "pluginver_01Jd5sK2nQ8wE4rT6yU1iO3p"
}
```

Since versions cannot be edited, any correction to the calibration steps means uploading another version.